For diff analysis or migration planning, a Claude Code slash command can take two files as arguments and reference both in its prompt. Anthropic's plugin-dev plugin shows how in its command-development skill: the body reads `Compare @$1 with @$2...`, where `$1` and `$2` are the positional arguments and the @ prefix makes each a file reference. The skill's `simple-commands.md` lists this template as Pattern 6, File Comparison.